**Q: We run the same kind of document audit every month. What can we actually reuse from one run to the next in the Claude Agent SDK?**

Each approach makes a different thing repeatable. With a single agent, you reuse the prompt. With subagents (workers that a lead agent spawns), you reuse the worker definitions, while Claude still decides turn by turn what to delegate. With a dynamic workflow, the orchestration itself is repeatable, because the plan is a JavaScript script that the Claude Code runtime executes.

If the sequence of steps in your monthly audit is what you want to keep, use a dynamic workflow: its script can be read, edited, saved, and re-run. Expect higher token use, and use Claude Code v2.1.154 or later (Python `claude-agent-sdk` 0.2.90 and up).